**Lab exercise: complete the Java program that queries Claude Opus 5.6**

*Setup.* You have JDK 25 or later and a Gradle or Maven project that depends on `com.anthropic:anthropic-java`, the Anthropic Java SDK. You have also either run `ant auth login` or set `ANTHROPIC_API_KEY`. Save your work as `src/main/java/QuickStart.java`.

*Tasks.*
1. Import the client class and the three message types.
2. Ask `claude-opus-5-6` one question with a 1000-token limit.
3. Print only the text in the reply.
4. Run the program.

*Solution.*

```java
import com.anthropic.client.okhttp.AnthropicOkHttpClient;
import com.anthropic.models.messages.Message;
import com.anthropic.models.messages.MessageCreateParams;
import com.anthropic.models.messages.Model;

static void main() {
    var client = AnthropicOkHttpClient.fromEnv();

    var params = MessageCreateParams.builder()
        .model(Model.CLAUDE_OPUS_5_6)
        .maxTokens(1000)
        .addUserMessage("How do tides work?")
        .build();

    Message message = client.messages().create(params);
    for (var block : message.content()) {
        block.text().ifPresent(textBlock -> IO.println(textBlock.text()));
    }
}
```

*Marking notes.* Task 1 draws on two packages. `AnthropicOkHttpClient` lives in `com.anthropic.client.okhttp`, while `Message`, `MessageCreateParams` and `Model` all come from `com.anthropic.models.messages`. The client itself is obtained from the static `fromEnv()` method.

For task 2, the request is assembled on a builder: the model constant, `maxTokens(1000)`, and `addUserMessage`, closed by `build()`. The finished object goes to `client.messages().create(params)`, which returns a `Message`.

Task 3 checks that you treat the reply as a list of content blocks. Calling `block.text().ifPresent(...)` runs the lambda for text blocks and skips any other block.

In task 4, the command depends on the build tool. Gradle users type `gradle run`, with `mainClass = "QuickStart"` set in `build.gradle.kts`. Maven users name the class on the command line: `mvn compile exec:java -Dexec.mainClass=QuickStart`.